# The Color System of the build-dashboard Skill

The build-dashboard skill, invoked as `/build-dashboard`, belongs to the Data Analyst plugin in Anthropic's GitHub repository anthropics/knowledge-work-plugins. It produces a self-contained interactive HTML dashboard, and its stylesheet opens with a color system written as CSS custom properties on `:root`. A custom property is a named value, such as `--bg-card`, that other rules read with `var(--name)`. The properties come in five groups: background layers, text colors, data accent colors, status colors and spacing.

## Background layers and text

Three backgrounds are defined. The page uses `--bg-primary: #f8f9fa`, cards use `--bg-card: #ffffff`, and the dark header uses `--bg-header: #1a1a2e`. Three text colors go with them: `--text-primary: #212529`, `--text-secondary: #6c757d` and `--text-on-dark: #ffffff`. The header rule shows how a background and a text color are paired by reference:

```css
background: var(--bg-header);
color: var(--text-on-dark);
```

## Accent colors for data

Six numbered variables supply colors for data:

```css
--color-1: #4C72B0;
--color-2: #DD8452;
--color-3: #55A868;
--color-4: #C44E52;
--color-5: #8172B3;
--color-6: #937860;
```

## Status colors

A separate group expresses status: `--positive: #28a745`, `--negative: #dc3545` and `--neutral: #6c757d`. The neutral value is the same hex code as `--text-secondary`. Two of the status colors mark the change figure on a KPI card, the card that shows one headline number:

```css
.kpi-change.positive { color: var(--positive); }
.kpi-change.negative { color: var(--negative); }
```

An element with the classes `kpi-change` and `positive` therefore renders in #28a745, while one with `kpi-change` and `negative` renders in #dc3545.